# Questions and answers: Raw Video Capture in the Zoom plugin

**Where is it, and what does it contain?**
"Raw Video Capture" is a Windows Video SDK example in the partner-built Zoom plugin within Anthropic's knowledge-work-plugins GitHub repository. It is C++ code that captures raw YUV420 frames from the Zoom Video SDK for custom processing.

**What kind of project needs it?**
One that has to work on individual frames. The example says to use the SDK's Raw Data Pipe for video compositing, recording to custom formats, custom video effects and AI/ML video processing.

**What decides whether a user is being captured?**
The `onUserVideoStatusChanged` callback of an `IZoomVideoSDKDelegate` decides it. For each user in the list, it checks the video status. It begins capturing when video is on and no capture exists yet for that user, and it stops capturing when video is off. `m_captures` is the map from users to their capture objects.

```cpp
ZoomVideoSDKVideoStatus status = user->GetVideoPipe()->getVideoStatus();

if (status.isOn) {
    if (m_captures.find(user) == m_captures.end()) {
        StartCapture(user);
    }
} else {
    StopCapture(user);
}
```

**In what order does `StopCapture` clean up?**
It calls `unSubscribe` on the user's raw data pipe, passing the capture delegate, the object that has been receiving frames. After that it deletes the delegate and erases the user's entries from the pipe map and the capture map.

**What happens when someone leaves?**
The `onUserLeave` callback loops over the departing users and calls `StopCapture` on each of them.

**What about captures that remain at the end?**
The destructor of the example's `MyDelegate` class walks `m_captures` and deletes each capture object left in it.